A stubbed reply such as `{"ok": true, "id": "mock_123"}`, sent in-session as a `user.custom_tool_result`, lets an agent on Claude Managed Agents act as if a connector had responded. The reply answers a call that appears as `requires_action`, made to a `custom` tool whose `input_schema` is realistic. Later, the real `mcp_toolset` entry takes that tool's place. Anthropic's launch-your-agent skill for Claude Code names this technique the custom-tool mock.